A code reviewer at a payments firm receives a pull request titled "much faster now," with no measurements attached. She is unwilling to approve it on the author's impression alone.

What she needs is a benchmark, a test that measures performance. Anthropic's article "Optimize code performance quickly" (October 6, 2025) says tools like Claude Code can generate benchmark tests to measure improvements objectively, helping developers validate whether optimizations actually deliver the expected gains. Measurement matters because, as the article notes, the size of a gain depends on the starting point.

Claude Code is an agentic coding tool used in the terminal. The author can run `claude` in the project and give a prompt like the article's example:

```
> Optimize this payment processing function and benchmark results
```